**Before I press "run all" on the Claude Cookbook multi-agent latency notebook, how big does a run get? I don't want a swarm of agents burning through my credit.**

Runs are bounded. In "Multi-agent teams under latency pressure and budgets", each run is one lead agent plus up to four helpers running concurrently. Calls are capped at fifteen per helper and forty for the lead. The helper limit is a Python constant:

```python
MAX_HELPERS = 4
```

That cap is a cost guard, not part of the clock mechanism that the recipe demonstrates. Running the notebook from top to bottom amounts to one short team run on `claude-fable-5-1` at effort `xhigh`, which takes about a minute. It still needs some API credit, since each agent makes several calls.